Claude Managed Agents, a beta feature of Claude Platform, is not eligible for zero data retention (ZDR). There is one exception: self-hosted Managed Agents under Legacy ZDR. Both parts of that exception matter, since it names the self-hosted form of Managed Agents and the Legacy ZDR terms together. Sessions in Managed Agents are stateful resources, and their transcripts persist until you delete them.